**How opening one file can pull in instructions**

A third-party archive, package or repository counts as untrusted input in a Claude Managed Agents (beta) cloud environment, because opening a single file inside it with `read` may bring instructions along. Instruction files in the same directory, or in parents as high as the sandbox's working directory, can be loaded. Their `@` path references are followed as far as five deep and may target any sandbox location, from `@docs/setup.md` to `@/etc/hosts`. No setting stops this short of disabling `read`. The files that start the chain are named `CLAUDE.md` and `AGENTS.md`.